A copywriter at a furniture company has two brand documents on her desk. One says "We believe in innovation." The other lists words to use and words to avoid. She wonders which one an automated brand search would take more seriously.

In the discover-brand skill of Brand Voice, Tribe AI's plugin for Claude Cowork, the word list wins on Specificity. This is the fourth of five ranking factors and carries 15% of the score. Its principle is that detailed, actionable guidance outranks vague principles. Specific rules with examples, such as "Use 'platform' not 'tool'", score 1.0. Detailed guidelines like "Tone should be warm but professional" score 0.7. General principles such as "Be authentic" score 0.4, and abstract values alone, such as "We believe in innovation", score 0.2. Her values statement therefore lands at the bottom of this factor, and the word list, if its rules come with examples, lands at the top.